**Comparison: overlapping components in the Antwork plugin for Claude**

Some parts of the Antwork social-media plugin touch the same subject while doing different jobs. Two pairs show the distinction.

**Analytics skill and audit skill.** The `antwork-analytics` skill is for understanding how social content is performing through Antwork. It pulls engagement metrics, ranks top posts, spots trends on each platform and compares time periods. The scope of `antwork-audit` is wider: it delivers a full audit, health check or scorecard of a social-media presence managed through Antwork. Engagement performance is only one of its areas, alongside voice consistency, posting cadence and content quality. For performance, the audit skill invokes the `antwork-performance` agent, which owns the Performance dimension and covers engagement totals, trends over time, top and bottom posts, and which platforms convert.

**Calendar skill and cadence agent.** Both involve preferred posting times, from opposite sides. The `antwork-calendar` skill plans and batch-schedules a content calendar, filling a week or month with posts across accounts and spacing them at the workspace's preferred times. The `antwork-cadence` agent assesses the schedule. As owner of the audit's Cadence & Timing dimension, it reviews posting frequency, gaps and clustering, whether posts hit the preferred posting times, and the scheduling backlog.

**The agents' shared trait.** `antwork-performance` and `antwork-cadence` are two of the plugin's five audit agents, the others being `antwork-content`, `antwork-growth` and `antwork-voice-analyst`. All five are read-only analysis agents, and each is responsible for one dimension of the Antwork audit.